**Connecting an MCP server that lacks Dynamic Client Registration**

Some MCP servers don't support Dynamic Client Registration; Slack was the example given when Claude Code addressed the gap on February 3, 2026. From version 2.1.30, OAuth client credentials could be configured in advance for these servers. The way to provide them is to run `claude mcp add` with the `--client-id` and `--client-secret` flags.